**Printing the current rules and finding an ID**

An engineer at a car rental company inherited Claude's network rules from a colleague who left no notes. He wants to see them all and then look closely at one.

The rules are domain entries, which allow or block hosts on a Claude Tag Bundle. The Claude Tag API (beta, Claude Enterprise organizations only) reads them with an Enterprise Admin API key that has `read:claude_tag`. In Python:

```python
client = anthropic.Anthropic()

domains = client.beta.organization.claude_tag.bundles.domains.list(
    "capp_011CZkZjLP1cWxj5EtMmdgbq"
)
for domain in domains:
    print(domain.id, domain.match.hosts)

domain = client.beta.organization.claude_tag.bundles.domains.retrieve(
    "apr_01Tk7mWb4XcQ9dF2yLs8Vn3e",
    bundle_id="capp_011CZkZjLP1cWxj5EtMmdgbq",
)
print(domain.match.hosts)
```

`list` takes the Bundle's `capp_` ID and returns a paginated list, newest first. The loop fetches more pages automatically, so he writes no paging code. `retrieve` takes the entry's `apr_` ID along with `bundle_id`.